A member's plugins remain findable in a Claude Enterprise organization even once that person has left: pass their `user_`-prefixed ID as `owner_user_id` to the Plugins API endpoint `GET /v1/organizations/plugins`. To separate organization plugins from members' plugins, set `owner_type` to `organization` or `user`. To look at one marketplace, use `marketplace_id`. A creation time range is written in RFC 3339 with `created_at[gte]`, `created_at[gt]`, `created_at[lte]`, or `created_at[lt]`. A plugin must satisfy every filter supplied, since they are joined with AND. An unmatched member or marketplace ID raises no error and simply yields an empty page.